**Seven resource types with matching create and delete tools**

Agents, automations, dashboards, forms, interfaces, models and reports each have a pair of tools, one for creating and one for deleting: `create_agent` and `delete_agent`, `create_automation` and `delete_automation`, `create_dashboard` and `delete_dashboard`, `create_form` and `delete_form`, `create_interface` and `delete_interface`, `create_model` and `delete_model`, `create_report` and `delete_report`. Workspaces have `create_workspace` as a further creation tool. All of these names belong to the Millentic connector, which brings a company's business data into Claude.